Callers to a hotel group's properties keep landing in the wrong menu, and the group's voice engineer wants to fix how calls are answered and passed along at every property by script. The properties are Zoom sub accounts, which points to the classic OAuth scope `phone:master`, "View and manage all sub accounts' Zoom Phone information".

The classic scopes reference in the Zoom plugin of Anthropic's knowledge-work-plugins repository places call routing under that scope. For auto receptionists it lists Add an auto receptionist, Update an auto receptionist, Get auto receptionist IVR, Update auto receptionist IVR (IVR being the interactive voice menu) and Delete a non-primary auto receptionist. It also covers shared line groups, call queue members and policies, group call pickup objects, call handling settings and directory backup routing rules, with entries such as List call queue members and Add directory backup routing rule.